**The mem-search skill**

`mem-search` is the search skill in Cowork Memory, a plugin listed in the Claude marketplace that keeps persistent memory across Cowork sessions. It searches that memory using either keyword search or semantic search, and the listing identifies the semantic method as TF-IDF. The skill is meant for questions such as "do we have any notes on X" or "did we decide anything about Z".